**Q: No browser policy blocks `claude://`, and the browser shows no error, so the browser can't be stopping it. Yet plugin connector sign-in in Claude Desktop on 3P still times out at the consent page. Ideas?**

The browser can block the link silently, so the lack of an error doesn't rule it out. Inspect the `Content-Security-Policy` header on the authorization server's consent page. If the authorization server, or a proxy in front of it, sends that header with a `form-action` directive that doesn't allow `claude:`, the browser can block the `claude://` link without any message. In Claude Desktop on 3P (third-party), sign-in to a plugin's remote MCP server then times out, because the link hasn't reached the app within five minutes.